**Comparison: five ways to run a Claude conversation, and your prefix check duties in each**

The prefix check applies when thinking blocks are sent back to a Claude model with preserved thinking. It confirms that `system`, `tools`, and the earlier messages still match what each block was written after. The stable feature lists nine models: `claude-opus-5-6`, `claude-opus-5-5`, `claude-sonnet-5-6`, `claude-sonnet-5-5`, `claude-haiku-5-5`, `claude-fable-5-2`, `claude-fable-5-1`, `claude-mythos-5-2`, and `claude-mythos-5-1`. An application that calls no model with preserved thinking has nothing to do.

For everyone else, the duty depends on what manages the history.

| Setup | Your duty |
| --- | --- |
| Claude Code, claude.ai, or Claude Managed Agents manages history | None |
| Claude Agent SDK manages history | None, as long as the system prompt you hand the SDK stays the same |
| Your own append-only code | None, provided nothing rewrites requests on the way |
| Your own append-only code with the MCP connector | Also pin each MCP server's tool list |
| Requests pass through a library, proxy, or gateway | Compare that layer's output with what you sent it |

"Append-only" means three habits: return assistant turns exactly as received, reuse one copy of `system` and `tools` for the whole conversation, and add updates only as new messages at the end that stay in place.

The system prompt condition is easy to break by accident. Consider a delivery-tracking bot whose system prompt includes today's date. When the clock passes midnight, the prompt changes, the prefix of the existing thinking changes with it, and that thinking turns invalid, so the next request can fail. The repair is to leave the original prompt alone and announce the new date in a message at the end.